In a TypeScript smart-home assistant, the developer wants to refuse an "unlock door" request from the outer loop, leaving the tool function unchanged.

Some Claude SDK tool runners (beta) allow this through a take-over. The runner yields each assistant message before tools run. The code inspects the tool call there, then sends the assistant message and a `tool_result` for every call itself. In TypeScript, with `toolResults` holding those blocks:

```typescript
runner.pushMessages(
  { role: "assistant", content: message.content },
  { role: "user", content: toolResults }
);
```

This stops the function only if every call gets a `tool_result`; pushing only the assistant turn lets the tools run. The developer should also limit the number of turns. A take-over also stops the function in Java, PHP (under the same condition) and Ruby. In Python and C# the function still runs, and Go has no take-over.